# Worked example: reconciling `allowed_domains` with `allowed_hosts`

A developer builds a Claude Managed Agents agent that reads product documentation. Two lists are involved. The cloud environment uses `limited` networking and has an `allowed_hosts` list. The agent's enabled `web_fetch` tool has its own `allowed_domains` list. The values are:

```text
environment allowed_hosts:   ["example.com"]
web_fetch allowed_domains:   ["docs.example.com"]
```

**First attempt.** Creating the session fails with a 400 error. With `limited` networking, every `allowed_domains` entry on an enabled web tool has to fall within `allowed_hosts`. An `allowed_hosts` entry stands for one exact host unless it begins with `*.`, which means `docs.example.com` is not within `["example.com"]`. Adding such an entry later, through a session update, fails with a 400 error too.

**A fix that does not work.** The developer turns on `allow_package_managers` and `allow_mcp_servers`. The mismatch remains, because these settings add no hosts for `web_search` or `web_fetch`.

**Two fixes that do.** Either drop the entry from `allowed_domains`, or list the host in the environment:

```text
environment allowed_hosts:   ["example.com", "docs.example.com"]
web_fetch allowed_domains:   ["docs.example.com"]
```

The agent needs the documentation, so the developer chooses the second. That choice has a side effect: a host in `allowed_hosts` is open to the sandbox too, not only to the web tools.

**What happens at run time.** The host list keeps applying during the session. A `web_fetch` call to a host that `allowed_hosts` does not match gives the agent a `url_not_allowed` error result, and `web_search` leaves such hosts out of its results. An empty `allowed_hosts` would yield no pages and no search results at all. These environment limits do not apply under `unrestricted` networking or in self-hosted environments.